Two engineers at a video streaming service are writing an on-call helper that checks deployment history during incidents. They call Claude from their own code through the Messages API, and may later move to Claude Managed Agents. The deployment history comes from a Model Context Protocol (MCP) server with no public address, so for now they paste its output into each request.

MCP tunnels on Claude Platform match this case. A tunnel gives Claude a path to an MCP server inside a private network, and the Claude Platform version is intended for apps and agents that you build with the Messages API or Managed Agents. Both their current design and their possible later one qualify.

On Claude Platform the feature is in research preview, so the engineers have to request access to the preview first. After that they set up a tunnel to the deployment server.